**How to write the findings file for `incident-triage-runbook`**

In the "Ship Your First Managed Agent" workshop (anthropics/cwc-workshops), the `incident-triage-runbook` skill has the SRE agent record its conclusions in structured form, on one condition: the agent was handed an incident id. The file exists so that the postmortem can be built from it.

**1. Use the prescribed path.** Save to `/workspace/findings/<INCIDENT_ID>.json`, substituting the id that the agent received.

**2. Follow the template.**

```json
{
  "incident_id": "INC-0000",
  "service": "checkout",
  "title": "one line, what users saw",
  "root_cause": {"ref": "<sha or component>", "summary": "one sentence on the mechanism"},
  "timeline": [{"time": "14:31:18", "event": "what happened"}],
  "evidence": ["one fact per line, with the number or timestamp that proves it"],
  "ruled_out": ["what you checked that turned out not to be the cause, and why"],
  "impact": {"metric": "p99_latency_ms", "baseline": 65, "peak": 3640, "unit": "ms"},
  "fix": "the immediate remediation",
  "caused_by_incident": null
}
```

**3. Describe the incident.** Give `title` a single line about what users experienced. Put a commit SHA or a component in `root_cause.ref` and the mechanism in `root_cause.summary`. Each `timeline` entry pairs a `time` with an `event`, and `impact` reports a `metric` with its `baseline`, `peak` and `unit`. The `fix` field holds the immediate remediation.

**4. Back every claim.** Each line of `evidence` carries one fact together with the number or timestamp proving it. Suspects that were examined and cleared go in `ruled_out`, each with the reason it was not the cause.

**5. Link related pages.** The template shows `caused_by_incident` as `null`. Replace it with another page's incident id when the service under investigation is a victim of that incident.